`/claude-api hillclimb` is a Claude Code command that runs an iterative search over cost and performance across models and effort levels.

```
/claude-api hillclimb
```

Given an evaluation, it splits the cases into train and test sets and proposes changes to the application that aim to reduce cost while maintaining baseline performance. Claude reads the failing train cases to guide the search. The final configuration is then scored on the held-out test set.